SEP-985, titled "Align OAuth 2.0 Protected Resource Metadata with RFC 9728," is a Standards Track proposal for the Model Context Protocol (MCP). Its author is sunishsheth2009, its creation date is 2025-07-16, and it was submitted as PR #985. The proposal has reached Final status, which means it is preserved as a historical record of the design as accepted. Protocol changes made after finalization do not appear in it, so anyone implementing MCP authorization should take requirements from the current MCP specification and its changelog.